Different jobs may call for different amounts of thinking, for example a short summary versus a difficult debugging session. With Claude Sonnet 5, the model already decides how much to think, since adaptive thinking is on by default. A developer who wants to steer that depth job by job picks a level for the `effort` parameter. Left alone, it sits at `high`, whether the model is used through Claude Code or the Claude API.